**Q: I'm new to the Anthropic TypeScript SDK. If I stream a Claude response, do I have to glue the chunks back together myself to get a normal message object?**

You don't. The stream returned by `client.messages.stream()` has a `finalMessage()` method, and awaiting it gives you the complete `Anthropic.Message` object even though the response was streamed. You can show text live and still get the full message afterwards.

```typescript
import Anthropic from "@anthropic-ai/sdk";

const client = new Anthropic();

const stream = client.messages.stream({
  model: "claude-opus-5-6",
  max_tokens: 64000,
  messages: [{ role: "user", content: "Hello" }],
});

for await (const event of stream) {
  // Process events...
}

const finalMessage = await stream.finalMessage();
console.log(`Tokens used: ${finalMessage.usage.output_tokens}`);
```

The returned message includes fields such as `usage`, read in the last line, and `stop_reason`.